An enum name or a supported feature in the Zoom Video SDK may differ depending on which Flutter wrapper version or native SDK version an app uses. This drift is flagged as a core note for Flutter developers in the partner-built Zoom plugin for Claude, along with one troubleshooting document on version drift and another on deprecated items and contradictions. The warning and both documents belong to the zoom-video-sdk-flutter skill in the GitHub repository anthropics/knowledge-work-plugins.